**Files API plus code execution for large tables (Claude API)**

The Files API and code execution together replace the practice of inlining large tables and artifacts in a Claude API prompt. The file is mounted, the model computes over it in the code execution sandbox, and only the answer enters the context. The pattern should be skipped when there is nothing to extract or compute. In that case the sandbox round-trip only adds tokens, and sandbox container time is billed hourly beyond a free allowance.